Kwame, a contractor maintaining an inventory integration, wants Claude to call his stock-lookup function from a script it writes. He has two questions: is the feature past beta, and what else must the request contain?

The feature is programmatic tool calling, in which a developer's tool is marked `allowed_callers` and Claude calls it from Python running in the sandbox. According to the Building blocks README in Anthropic's `anthropics/cwc-workshops` repository, it is generally available.

There is one dependency. The same request must include a code execution tool of version `20260120` or later. Code execution is the feature that runs Claude's code in Anthropic's sandbox, which is where the calling script lives. Kwame should check two things: that a code execution tool is present in that request, and that its version is not earlier than `20260120`. The workshop's `02_programmatic_tools.py` shows the feature running.